# Resources attached to a deployment in the Anthropic Terraform provider

The Anthropic Terraform provider, which is in public beta, manages an Anthropic organization and its Claude Managed Agents resources as code. Its `anthropic_beta_deployments` data source returns deployments in a read-only list called `items`. Inside each deployment, `items.resources` describes the resources attached to sessions created from that deployment, echoing the input minus write-only credentials.

Each entry in `items.resources` has one of three nested attribute types: `file`, `github_repository` or `memory_store`.

A `file` entry points at something uploaded earlier. Its `file_id` is the ID of a previously uploaded file, and its `mount_path` says where the file appears in the container. That path defaults to `/mnt/session/uploads/<file_id>`.

A `github_repository` entry carries three attributes. The `url` is the GitHub URL of the repository. The `mount_path` is the location in the container, and its default is `/workspace/<repo-name>`. The `checkout` names the branch or commit to check out, and it defaults to the repository's default branch.

A `memory_store` entry identifies its store through `memory_store_id`, an ID in the form `memstore_...`. The store must belong to the caller's organization and workspace.

This configuration lists the resources of every active deployment:

```hcl
data "anthropic_beta_deployments" "active" {
  status = "active"
}

output "deployment_resources" {
  value = data.anthropic_beta_deployments.active.items[*].resources
}
```

All of these attributes are read-only, so the data source reports what is attached and does not change it.